**Q: My eval run for a Claude-powered app reports zero errors, so every zero score must be a real model failure. Right?**

Not necessarily. Some harnesses (the code that runs eval cases) score an infrastructure failure as zero instead of raising it as an error. Open the transcripts of the zero-scored cases and look for infra markers: retries exhausted, stall ceilings, or empty outputs. Cases carrying those markers belong in the harness/infra bucket along with cases that errored outright, and they call for a harness fix. Because these zeros are already counted in the score, decide on a rule for handling them before you compare scores between versions of the app.